Everything about a solar installer's quote-drafting assistant is automated in Terraform, and its provider block uses Claude Models on Google Cloud (Anthropic managed). The developer wants a workspace to use the company's own encryption key and asks which steps the pipeline performs.

On this platform the work is split between Terraform and the Claude Console. With the Anthropic Terraform provider, he applies the `anthropic_external_key` resource. After that, he verifies the key and attaches it to the workspace in the Claude Console, following the guide to setting up CMEK with Google Cloud KMS.

This path applies because of the platform in the provider block, regardless of where the key is stored. Anthropic needs access to the key before it is attached, and the attachment is permanent: the key can't later be detached or replaced.